**Q: I assumed the Claude iOS drafting feature only works with Apple's Messages and Mail. I use WhatsApp and Gmail for everything, so is it useless for me?**

That assumption is mistaken, because the Claude iOS app isn't limited to Apple's two apps. A message that Claude drafts can be handed to third-party messaging apps such as WhatsApp, Slack, Messenger and Signal. An email can open in another email app such as Gmail or Outlook, with the subject and content already filled in.

Ask Claude for the draft, check the preview it shows, and tap the message card. Once the text is in your messaging or email app, review it, make any edits, and send it yourself the way you usually do. Drafting messages and emails is supported on all Claude plans.